Does a token need the Anthropic audience if the federation rule says nothing about audiences? For Idira Secure Workload Access (SWA) workloads calling the Claude API through Workload Identity Federation, it does. Anthropic's rule looks for `https://api.anthropic.com` in the JWT-SVID, the short-lived JWT carrying the workload's SPIFFE ID, even with the field left out. A workload should request its token for that URL in both cases. The rule field that states the value explicitly is `audience`, inside `match`.